`IChatClient` is an interface from the `Microsoft.Extensions.AI.Abstractions` library, and the Anthropic C# SDK provides an implementation of it. Through that implementation, `AnthropicClient`, the SDK's client for the Claude API, can be used with other libraries that integrate with these core abstractions. The same holds for `Anthropic.Services.IBetaService`.